**I'm new to the Zoom plugin for Claude. For the multi-platform Video SDK use case, I assumed it just chains one skill per platform, so four skills. Is that right?**

Not quite: it chains six. The "Native Video SDK Multi-Platform Delivery" use case in the Zoom plugin, a partner-built plugin in Anthropic's knowledge-work-plugins repository, lists four platform skills, which are zoom-video-sdk-android, zoom-video-sdk-ios, zoom-video-sdk-macos, and zoom-video-sdk-unity. It adds two skills that are not named for a platform, zoom-video-sdk and zoom-oauth. In the order the guide gives them, the full list is zoom-video-sdk, zoom-video-sdk-android, zoom-video-sdk-ios, zoom-video-sdk-macos, zoom-video-sdk-unity, and zoom-oauth.